Mechanics at a repair garage chat with an assistant through a whole job, and its warranty-claim tool comes up perhaps once a week. The developer adds that tool only when a keyword appears, and frets about what a late addition does to the cached prompt.

The Claude API covers this case with a tool property. Mark the warranty tool like so:

```json
"defer_loading": true
```

The tool is then excluded from the initial system prompt. It loads on demand when tool search (for example `tool_search_tool_regex_20251119`, a server tool) returns a `tool_reference` for it. That load can happen in the middle of a conversation without invalidating an existing prompt cache entry.

Cache breakpoints, set with `cache_control`, go on tools that aren't deferred, such as the everyday parts lookup. A deferred tool can't carry `cache_control` itself.